Injected state, the conversation history and context constructed before an eval's test message, is something most teams fail to test properly, according to Anthropic's "A guide to the anatomy of effective commerce agents" (September 2, 2026). The guide says a case should encode the preconditions of a failure, not just the task. If a behavior only emerges after a busy first turn with several tool calls, or after a contradiction earlier in the session, a case starting from a clean state passes on every config and provides no meaningful data.